**When a browsing task requires signing in**

If there is no way to finish a web task without being logged in, give Claude an account set aside for that purpose and holding few privileges. A person should still approve every account-changing action. The broader principle is to keep Claude separated from sensitive data and sensitive actions, so that instructions planted in a page (prompt injection) have little within reach. These measures are recommended for applications built on the Claude API's browser use tool, where the application runs the browser.